Inheriting a greenhouse-monitoring project, a contractor finds the string `managed-agents-2026-04-01` in a config file with no comment beside it. It looks like a build tag or an expiry date, and she wants to know why every call from the watering-schedule agent sends it before she touches anything.

The string is a beta header. On Claude Platform, beta headers give developers access to experimental features and new model capabilities before those become part of the standard API. This one is required for Claude Managed Agents, whose agent toolset supplies the built-in tools, such as `bash`, `read` and `grep`, that the watering agent uses on sensor logs. That toolset is in beta on every model and on all three platforms that offer it: the Claude API, Claude Platform on AWS and Amazon Bedrock.

She keeps the value and adds a comment saying that it unlocks the Managed Agents beta.